A Messages API response object carries an `id`, a `type` of `"message"`, a `role` of `"assistant"`, a `content` array of blocks, the `model`, a `stop_reason`, a `stop_sequence`, and a `usage` object with `input_tokens` and `output_tokens`. This example response comes from `claude-opus-5-6` after the prompt "Hello, Claude":

```json
{
  "id": "msg_01XFDUDYJgAACzvnptvVoYEL",
  "type": "message",
  "role": "assistant",
  "content": [
    {
      "type": "text",
      "text": "Hello!"
    }
  ],
  "model": "claude-opus-5-6",
  "stop_reason": "end_turn",
  "stop_sequence": null,
  "usage": {
    "input_tokens": 12,
    "output_tokens": 6
  }
}
```